Before pasting a Claude Managed Agents stream URL into a command line, check whether it contains literal square brackets. The shell reads an unquoted `[]` as a glob pattern instead of plain text, and the opt-in parameter for live previews (incremental events during generation) ends in exactly those two characters. Wrapping the URL in quotes solves it. Replacing the brackets with `%5B%5D` also does, which turns `event_deltas[]=agent.message` into `event_deltas%5B%5D=agent.message`.